**Worked example: a partial rollout of Claude Code Remote Control**

Consider a hypothetical company on a Claude Enterprise account. One engineering team is ready to use Claude Code Remote Control, while the other teams are not ready yet. Each team has its own custom role, meaning a role with permissions that the company edits in admin settings.

The Owner's starting point is an announcement in Anthropic's claude.com changelog, which said that Enterprise custom roles now cover both Claude Code cloud sessions and Remote Control, so that Owners can control access to each by role. Since Remote Control is a role permission, the Owner does not face a choice between everyone and no one. The permission goes to the ready team's role, and the remaining roles are left without it until their teams are prepared.

Next the Owner turns Remote Control on in admin settings. Claude asks for confirmation at this point and displays the custom roles that hold the Remote Control permission. If the list shows only the ready team's role, it matches the plan. If another role appears there, the Owner learns of it before anyone gains access, which is the reason the list is shown.

Cloud sessions would follow the same pattern. They are also a custom role permission that can be rolled out team by team, and switching them on in admin settings likewise brings up a confirmation naming the roles that have that permission.